Recipes get added to a catering company's document folder every week, and Tobias, who runs its MCP server on v1 of the TypeScript SDK, wants clients to see which ones are currently available without him editing a fixed list.

Anthropic's mcp-builder skill, in the anthropics/skills repository, shows dynamic listing in its Node/TypeScript guide, which applies only to projects that already depend on SDK v1. Resources are data exposed by URI, and `server.registerResourceList()` takes an async callback that fetches the available documents and describes each one:

```typescript
server.registerResourceList(async () => {
  const documents = await getAvailableDocuments();
  return {
    resources: documents.map(doc => ({
      uri: `file://documents/${doc.name}`,
      name: doc.name,
      mimeType: "text/plain",
      description: doc.description
    }))
  };
});
```

Every item in the returned `resources` array has four fields: `uri`, `name`, `mimeType` and `description`. Tobias's list is built from whatever `getAvailableDocuments()` returns.